**Per-workspace listing isn't the whole channel inventory**

Going workspace by workspace doesn't finish a report on Claude's Slack configuration for some organizations, because channels can also be stored under a different ID. Those need a listing of their own, on top of the per-workspace results from the Claude Tag API, a beta restricted to Claude Enterprise organizations. The ID in question is the Grid's, and the extra pass is required when the organization has connected a Slack Enterprise Grid.